# How Claude Ship is billed

Claude Ship groups three agents for GitHub pull requests under one name, and all three share a billing model. Code Review, which posts findings as inline comments, is generally available. PR Steward, which pushes fixes, and Claude Approvals, which reports who still has to approve, are both in public beta. Beta status doesn't make an agent free.

## The shared model

Token usage is the basis of the charge for each agent. The cost is drawn through the organization's usage credits, and it is kept apart from the usage that a Team or Enterprise plan already includes. A budget for Claude Ship is therefore a budget for usage credits. PR Steward needs early attention here, because it has no spend limit of its own until you set one.

## What Claude Approvals charges for

Claude Approvals applies a policy file, `.claude/approvals.yml`, whose rules can name classifiers such as `claude/code_review`. Two kinds of work appear on its bill:

- runs of classifiers
- Code Reviews that a policy asks for

The second item means that review costs can originate from the approval policy and not only from Code Review's own settings. Observe mode, in which the **Claude Approvals** check reports what the policy would decide, is billed too.

## Promotional credits

Enterprise organizations that are eligible can claim promotional credits for Claude Ship. Eligibility, the size of the credit, and the dates are all defined in the [credit terms](https://support.claude.com/en/articles/17603594-free-code-review-promotional-credits-for-claude-enterprise), so read them before counting the credit in a cost estimate.